**Q: I registered our OAuth client with a `localhost` redirect on a different port. Do I have to re-register it on `127.0.0.1:53280` for Claude Desktop?**

No. The standard redirect URI for a Claude Desktop managed MCP server is `http://127.0.0.1:53280/callback`, but when your registered URI uses `localhost` or a port other than `53280`, you can fill in **Callback host** and **Callback port** with the host and port from that registration. Both fields are available once the server's **OAuth** menu in the Enterprise Admin Console is set to **Bring your own client**. Microsoft Entra ID is the exception: it accepts any loopback port, so leave both fields empty for Entra.